**Artifacts capability (Claude Enterprise custom roles)**

Artifacts is one of the capabilities that a custom role on the Claude Enterprise plan can grant. A custom role is a set of permissions that controls feature access for members whose role is set to "Custom." With Artifacts granted, a member can create and publish artifacts from Claude Code and Claude Cowork and share them within the organization. A member without it can still open artifacts that others share with them, comment on them, and change their data, up to Contributor access. That member can't create, edit, publish, or share artifacts.